brand-voice-channel-adaptation, a skill in the Brand Tone Skills - Automations.app plugin on the Claude marketplace, works from one approved message. The plugin's listing says it adapts that message into consistent variants for website, email, social, in-app and sales use, giving each a structure and tone appropriate to its channel. The skill is meant for coordinated campaigns or editorial rollout.